**Our legal aid clinic handles evictions and criminal records. Which Claude for Legal artifacts fit, and which law do they follow?**

Three artifacts, or interactive tools, in Anthropic's Claude for Legal gallery are relevant. Rising for Justice built two of them, and both are based on D.C. law. Rent Ledger Reviewer helps attorneys find errors in a landlord's rent ledger when preparing an eviction case. Record-Sealing Screener helps attorneys assess whether a client's criminal record is eligible for sealing.

The third is Record Clearance, built by The Access Project. It helps legal aid teams work out whether a client's record can be cleared under their state's rules.